**Two Layers of Misuse Detection: Enterprise Frontier Safeguards**

Anthropic announced on November 23, 2026 that Enterprise Frontier Safeguards (EFS) was in public beta. EFS detects sophisticated misuse while remaining compatible with zero data retention (ZDR), the arrangement under which neither Anthropic nor any cloud provider retains an enterprise's data.

The first defensive layer consists of Claude's classifiers. These are Anthropic's real-time safeguards, and they screen individual requests to assess whether a request might cause harm. Customers who rely on legacy ZDR are protected by this layer. Anthropic points to a limit of request-by-request screening: sophisticated attacks generally unfold across multiple queries, and any one of those queries might look harmless when examined alone.

The second layer, called automated safety monitoring, is meant to catch attacks of that kind. Instead of judging a request in isolation, it looks for patterns of misuse across many requests. EFS lets Anthropic provide this layer without storing customer data, because the monitoring system analyzes data that is held entirely on infrastructure the customer controls.

The output of the second layer is the Safety Case. Whenever automated safety monitoring finds a risk, it creates a Safety Case for the customer to review. A customer can read these cases from their own cloud storage or through an API, and can integrate them with security information and event management systems. Safety Cases do not include inputs and outputs.